An IT consultant is building an onboarding tool for a furniture retailer. The tool should set which GitHub repositories Claude can touch from Slack, and before writing code she needs to know whether the retailer qualifies and how mature the interface is.

The interface she needs is the Claude Tag API, which manages the repositories of a Claude Tag Bundle. A Bundle gives Claude access to GitHub repositories wherever it is attached in Slack.

Two conditions apply. First, the Claude Tag API is available to Claude Enterprise organizations only, so the retailer must be a Claude Enterprise organization. Second, managing Bundle repositories is a beta feature, and its beta header is `experimental-claude-tag-2026-10-21`. In the Python SDK, the calls sit in the beta namespace, under `client.beta.organization.claude_tag.bundles.repositories`.